**A one-entry `configs` array that disables a tool**

`configs` with a single `"enabled": false` entry removes one Model Context Protocol (MCP) tool from a Claude Managed Agents (beta) agent. This `mcp_toolset` blocks `delete_repository`:

```json
{
  "type": "mcp_toolset",
  "mcp_server_name": "github",
  "configs": [{ "name": "delete_repository", "enabled": false }]
}
```

`default_config` is omitted. All tools that a server exposes are enabled by default, so the remaining tools of the `github` server stay available to the agent.